`--beta` is the `ant` CLI option for supplying `efs-2026-10-01` on workspace requests that set `inference_data_privacy`. Attaching and detaching customer-owned storage in Enterprise Frontier Safeguards (beta) are requests of this kind, and the CLI does not add the `anthropic-beta` header to them for you. Add this to the command:

```
--beta efs-2026-10-01
```

The Anthropic SDKs, including Python, TypeScript, and C#, behave the same way on these requests, so you pass `efs-2026-10-01` to the SDK yourself.